**Q: One of my connected MCP servers offers events. How does Claude Code subscribe to them, and how does it read them afterward?**

Two built-in tools split that job. `McpEvents` lists the events that connected MCP servers offer and subscribes to one. `ReadNotifications` reads MCP events. So discovery and subscription belong to `McpEvents`, and reading belongs to `ReadNotifications`. The second tool has a wider scope than MCP alone: it also reads the notifications queued for a cloud session or a Remote Control session. If you refer to either tool in permission rules, subagent tool lists or hook matchers, use the exact strings `McpEvents` and `ReadNotifications`.